After creating an internal integration in Notion, an admin has a secret that Claude Tag needs in order to connect. That value goes into the field labeled "Claude's integration secret" on the Notion connect form. The host `api.notion.com` does not have to be typed in, because it is already the preset value of the form's other field, "Allowed websites".